**Basic Docs: Government Forms Filled Out with Claude**

Basic Docs is a plugin listed on the Claude marketplace whose main purpose is filling out government forms with Claude. The forms its listing names include the W-9, the I-9, USCIS forms such as the I-130 and the N-400, and the U.S. passport application, which carries the form number DS-11.

The listing describes the work in four stages. Claude first finds the form. It then explains each box in the agency's own words, meaning the wording of the government body behind the form. Next it fills the form with what the person says. Last, it gives a link where the person can check, sign and download the PDF.

Two limits come with this process, and the listing puts them in one sentence: "Not legal advice, and it hands nothing in." A completed form therefore ends up with the person as a PDF, and Basic Docs does not submit it to an agency.

On cost and data, the listing says that the plugin is free and needs no account. Answers stay in the link that it provides, and a PDF that a person sends is deleted after 24 hours.

The plugin has seven listed parts. One is a connection named Basicdocs, which connects to mcp.basicdocs.app. The other six are components named for their tasks:

- basicdocs-digital-nomad-visa
- basicdocs-documents
- basicdocs-forms
- basicdocs-freelancer-us
- basicdocs-merge-pdf
- basicdocs-moving